**An in-memory fix that the next turn undoes**

A handler for Claude Mythos 5.2 catches a 400, removes thinking from a temporary copy of the messages, and gets a good response. The following turn loads the untouched transcript from storage. Two things go wrong: the blocks the Claude API refused are sent again, and their return invalidates the new thinking produced during their absence. The preserved-thinking check, which ties each block to the conversation that produced it, calls for persisting each strip and leaving removed blocks out for good.